DocuSeal's plugin for Claude covers two kinds of work with document templates. A user can search the templates they already have by name, and a user can upload a new PDF to turn it into a signable form. According to the plugin's Claude marketplace listing, the fields in forms created from uploaded PDFs are auto-detected.